# Comparing the Three Skills in the Microsoft Docs Plugin

The Microsoft Docs plugin for Claude, which draws on Microsoft's official documentation, includes three skills: `microsoft-docs`, `microsoft-code-reference` and `microsoft-skill-creator`. Their names are similar, but each does a different job.

| Skill | Main job | What it deals with |
|---|---|---|
| `microsoft-docs` | Guides documentation lookups | Concepts, tutorials, configuration, best practices |
| `microsoft-code-reference` | Validates SDK code | Method signatures, parameter types, deprecation status |
| `microsoft-skill-creator` | Helps build custom knowledge packages | Local reference content plus dynamic documentation lookups |

**Looking up versus checking.** The `microsoft-docs` skill is concerned with finding information. It guides lookups when the subject is a concept, a tutorial, configuration or a best practice. The `microsoft-code-reference` skill instead takes SDK (software development kit) code and validates it against official API references and working examples. Its checks confirm a method's signature, the types of its parameters and whether it is deprecated, and the plugin's marketplace listing places those checks before the code ships.

**Using versus building.** The third skill differs from the other two in that it helps the user make something new. With `microsoft-skill-creator`, a user builds a custom hybrid knowledge package for a specific Microsoft technology. Such a package is hybrid because it joins two kinds of material: reference content held locally, and documentation that is looked up dynamically.